A legal operations specialist, Aiko, is setting up tooling for her department and wants to know which files feed the preservation notices, so that she can check the right names and house wording are in place.

The `/legal-hold` skill in the `litigation-legal` plugin of Anthropic's anthropics/claude-for-legal repository loads three files from one directory:

```
~/.claude/plugins/config/claude-for-legal/litigation-legal/matters/_log.yaml
~/.claude/plugins/config/claude-for-legal/litigation-legal/matters/[slug]/matter.md
~/.claude/plugins/config/claude-for-legal/litigation-legal/CLAUDE.md
```

`_log.yaml` supplies the matter's log row, with its `legal_hold` fields and status. `matter.md`, found under the matter's slug, supplies the context: counterparty, facts, and key custodians (people likely to hold responsive material) taken from `internal_owners`. `CLAUDE.md` supplies house style: the pointer to the litigation hold template, the privilege marking and the escalation norms. If suggested custodians look wrong, Aiko should check `internal_owners` in `matter.md`; if the wording looks wrong, she should check the template pointer in `CLAUDE.md`.